The employee handbook at Deshawn's restaurant group has carefully set headings and lists. He needs one clumsy sentence fixed and a long section reworked, and he does not want the layout disturbed.

In Google Docs, the Claude for Google Workspace add-on (public beta as of October 6, 2026) treats those two jobs differently. For the small one, Claude can fix a sentence or restyle a heading in place without touching the surrounding formatting. For bigger rewrites, it can propose edits as suggestion cards in the sidebar beside the document. Each card highlights the passage it would change, and the user can apply or dismiss it. Deshawn can therefore have the sentence corrected where it sits, then go through the cards for the long section and keep only the rewrites he wants.